# From bare host to a filled bin/ folder: stages of a Zoom Meeting SDK Linux setup

This sequence traces the Meeting SDK Linux reference in the partner-built Zoom plugin, found in the repository anthropics/knowledge-work-plugins.

**Stage 1: the platform.** The host is an x86_64 machine running Oracle Linux 8, CentOS 8/9 or Ubuntu 22+. It needs gcc/g++ with C++11 support and cmake 3.16+.

**Stage 2: repositories, for CentOS 9.** On that version the reference turns on required repositories with `sudo dnf config-manager --set-enabled crb`, followed by `sudo dnf install epel-release epel-next-release`.

**Stage 3: the top of CMakeLists.txt.** The reference's template matches the platform requirements. It opens with `cmake_minimum_required(VERSION 3.16)`, adds the flags `-std=c++11 -g -O0`, and sets the build type to Debug. PkgConfig and ZLIB are both required packages.

**Stage 4: finding GLib.** The main loop requires GLib, so the template calls `pkg_check_modules(GLIB REQUIRED glib-2.0)` and `pkg_check_modules(GIO REQUIRED gio-2.0)`.

**Stage 5: the end of CMakeLists.txt.** Three file operations close the template. A symbolic link named `libmeetingsdk.so.1` is made to point at `libmeetingsdk.so`, then `config.txt` is copied to `bin/`, and finally the SDK files are copied there too.

```cmake
execute_process(COMMAND ln -sf libmeetingsdk.so libmeetingsdk.so.1
    WORKING_DIRECTORY ${CMAKE_SOURCE_DIR}/lib/zoom_meeting_sdk
)
configure_file(${CMAKE_SOURCE_DIR}/config.txt ${CMAKE_SOURCE_DIR}/bin/config.txt COPYONLY)
file(COPY ${CMAKE_SOURCE_DIR}/lib/zoom_meeting_sdk/ DESTINATION ${CMAKE_SOURCE_DIR}/bin)
```